**Finding Security Center in the Compliance API settings**

Security Center in Claude organization settings can be set to show 7 or 30 days of changes. Searching the Claude Compliance API's effective settings (`GET /v1/compliance/organizations/{organization_id}/settings`) for it requires knowing that its entries begin with `security_posture`. The number of days is the integer `security_posture_comparison_window_days`, and whether the Security Center page is on at all is the Boolean `security_posture_page_enabled`.